# Questions and answers on the rationale of the MCP Tasks Extension

These answers describe SEP-2663, the Final-status Tasks Extension proposal for the Model Context Protocol (MCP), created 2026-04-27. It documents the design as accepted, and the current specification holds the authoritative requirements. A task is an asynchronous handle that a server returns from `tools/call` in place of a final result.

**Are tasks a niche feature for special requests?** SEP-2663 intends otherwise. Allowing unsolicited tasks alongside immediate results promotes them from a parallel, specialized concept to a first-class one, aimed at all persistent operations.

**What justified a change of that size?** The proposal pointed to the experimental state of tasks and to MCP's shift away from stateful protocol interactions. It also aimed to make the specification as a whole less complex.

**Was a non-breaking route available?** One was proposed, and it looked better at the time because it implied no breaking changes on top of the initial tasks specification. Under that alternative, a regular result could answer a task-augmented request on two conditions: tasks had to be supported, and the client had to support immediate task results. SEP-2663 chose unsolicited tasks over it.

**Is the design tied to Multi Round-Trip Requests?** The unsolicited-task approach lines up with SEP-2322 (Multi Round-Trip Requests), but the two proposals are not coupled.

**How do errors reach the client once work becomes a task?** Two mechanisms exist. Protocol-level issues come back as standard JSON-RPC errors, and errors in running the underlying request are reported through the task status.